A real estate research assistant pulls listings, tax records and school data at once, each taking minutes. The product owner insists that buyers see Claude's findings on each piece as it lands. The developer has been scraping response text, with patchy results.

These lookups are async tool calls on Claude Platform. On some models, text that Claude writes before calling `wait` (the tool for waiting on a result) can arrive as a `thinking` block that is empty at the default `thinking.display`. A send-to-user tool, which sends the user a message, gives those reports another route.

Setup has two parts. First, declare the tool in `tools` on the very first request, the same as the wait tool. Second, write system prompt instructions telling Claude to use the tool for reports made while calls are running, and to answer in ordinary text when no call is running.